Beatriz types fast. She is a technical writer who drafts long prompts, and she worries that a suggestion could pop up just as she presses Enter, so that the key meant to send her text accepts something she never read.

Claude Code 2.1.251 changed the timing of two kinds of prompt. Plugin/LSP install suggestions and the auto-mode default offer now wait until the user has sent or cleared what they are typing. The reason given is that the Enter that sends a prompt can't answer them.

Beatriz needs only to be on 2.1.251 or later. While text sits in her input, these suggestions and the offer hold back. Once she sends the prompt or clears it, they can appear, and she answers them with a separate keypress.